**My Zoom bot is going to show people some buttons and also a little form to fill in. I've been assuming both of those come back to my webhook as the same "interaction" event. Have I got that right?**

No, they are two separate event types. According to the Team Chat webhook events reference in the partner-built Zoom plugin (part of Anthropic's knowledge-work-plugins GitHub repository), the Zoom Chatbot API sends `interactive_message_actions` when a user clicks a button and `chat_message.submit` when a user submits a form. A bot that offers both buttons and a form needs to handle both names. The handler checklist in that reference also says to route by event type and action values.